Too many approval prompts from an agent's GitHub MCP tools? In Claude Managed Agents those prompts come from the default policy for MCP toolsets, `always_ask`, which holds every call for approval. Fewer prompts are available through the `auto` policy, where the server decides call by call, and the trade-off is that some calls to the outside service will run unreviewed by anyone. For that reason, the advice is to leave the `mcp_toolset` on its default and switch only when the user has asked for fewer approvals.